**Beyond invoices, clients and reports, what other tools show up for BillingMart's MCP server?**

BillingMart's listing in the Claude marketplace also names these tools: `charge_saved_method`, `activate_live_gateway`, `billing_status`, `ai_credits_status`, `automation_upcoming`, `create_api_key` and `cancel_workspace_deletion`. They sit alongside the invoice, client, bill and reporting tools of the same server. The listing's general rules are worth remembering when you see a name like `charge_saved_method`: each tool operates within the connected user's existing access rights, and actions that send communications or move money become requests for human approval in BillingMart.